One endpoint, CloudWatch metrics and IAM-based access controls describe how agents get at the capabilities of a managed server that connects them to AWS through MCP. Whether an agent is searching AWS documentation or running a Python script in the sandboxed environment, it goes through that single endpoint. The product that works this way is the AWS MCP Server, titled "AWS MCP" in the Claude marketplace.